**Retiring a shared Foundry API key used by the Claude Office add-in**

Making stored copies of a Microsoft Foundry key useless means regenerating it in Azure Portal, Keys and Endpoint, but that step comes last. The updated manifest has to be deployed first and must have reached the affected users. Those users then log out of Claude for Microsoft 365 and sign back in. They need a warning before they do, because logging out erases their saved Claude for Outlook conversations and writing style. Followed in this sequence, the steps move API key users to keyless sign-in.